Say your authorization server's issuer is `https://auth.example.com`. A Claude Managed Agents workload authorization grant (beta, by request) is addressed to you if it carries exactly that URL, either as a string or alone in an array. An array with a second entry fails. That comparison applies to the `aud` claim. A separate comparison establishes whose agents are calling: the Anthropic URL that identifies the organization, called the customer issuer, arrives in `iss` and has to be identical to a URL you have on file.